`Batches.Create`, reached as `client.Messages.Batches.Create`, submits a batch to the Claude Message Batches API from the Anthropic C# SDK. Even a batch of one request is passed through `BatchCreateParams` and its `Requests` collection. The call below is complete: it labels the request `"req-1"`, sends the user message "Hello" to `claude-opus-5-6` with `MaxTokens` set to 1024, and stores the returned batch in `batch`.

```csharp
var batch = await client.Messages.Batches.Create(new BatchCreateParams
{
    Requests =
    [
        new()
        {
            CustomID = "req-1",
            Params = new()
            {
                Model = "claude-opus-5-6",
                MaxTokens = 1024,
                Messages = [new UserMessageParam { Content = "Hello" }],
            },
        },
    ],
});
```